**Per-user Git SSH client stops working when I launch Claude Desktop as administrator. Expected?**

Yes. A per-user OpenSSH client, named with a `%LOCALAPPDATA%\` path in `sshClientPath` on Windows (Claude Desktop 4.4212.0 or later), makes the connection for an SSH remote session only if Claude Desktop runs without administrator rights.

Location is checked as well. With every link and junction followed, the path has to resolve to a file in `AppData\Local` under the signed-in user's profile folder. Claude Desktop checks where the client is, not who can write to its folder, so it falls to administrators to make sure that no other user can write there.